**The create-plugin response came back. Which value should my pipeline persist?**

Save `latest_version_id`. When you create a plugin from your first build with `POST /v1/organizations/plugins` in the Claude Enterprise Plugins API, that build becomes the served version, meaning the one members get. The response's `latest_version_id` is that build's version ID, and a release pipeline should treat it as the version it wants served. You use it again during setup, first to check the build's content scan and then to pin the plugin by setting `served_version_id`.

Being served does not make the plugin available to anyone yet. A plugin created through this API inherits its marketplace's default installation setting, which is `not_available` unless someone has set one.